**When does an async tool call get `"status": "failed"`?**

*Writing error handling for a Python loop on Claude's Messages API. Is failed only for crashes in the background work?*

Two moments call for it, and both use a `tool_result` block with `"status": "failed"`. The first is immediate. If a required input is missing or isn't a string, return the failure without starting any work:

```python
package = tool_input.get("package")
if not isinstance(package, str):
    return {
        "type": "tool_result",
        "tool_use_id": tool_use_id,
        "content": "Missing input: package",
        "status": "failed",
    }
```

The second comes later, when background work raises an error. Put the exception's type and message in `content`:

```python
error = future.exception()
if error is not None:
    result = {
        "type": "tool_result",
        "tool_use_id": tool_use_id,
        "content": f"{package}: {type(error).__name__}: {error}",
        "status": "failed",
    }
```

Async tools need a model that supports them.